**Q: I gave Claude Code a huge screenshot of a dashboard and it missed the tiny labels in one corner. Can it really see images, and how do I get it to catch small details?**

It can. The Read tool in Claude Code returns PNG, JPEG, GIF, and WebP files as visual content that Claude sees. With a large screenshot, though, Claude may be looking at a downscaled version, which can lose fine detail.

The fix is to ask Claude to crop the region you care about, for example with ImageMagick run through the Bash tool, and then read the cropped image. Try a request like "crop the bottom-right corner and read the crop."

File size has a hard ceiling as well: Read refuses any image file larger than 128 MB.